Lena, a freelance developer, wrote a few hundred lines of her own code to check that the tool schemas arriving at her Model Context Protocol (MCP) client are well formed. It works on simple cases, and she has not touched it in months.

SEP-1613, an MCP proposal created on 2025-10-06 with Final status, points her elsewhere. It recommends that MCP implementations use well-maintained JSON Schema validator libraries and keep them updated, just as with any other dependency. The same proposal made JSON Schema 2020-12 the default dialect and requires clients to validate schemas according to their declared or default dialect and to support at least 2020-12.

Lena can replace her checker with a maintained library that handles 2020-12 and add it to her regular dependency updates. The current MCP specification holds the authoritative requirements.